Moderators of a multiplayer game's admin console want Claude to help with server upkeep, but wiping a world save must never happen until a human says yes.

On the Claude API, the preferred design is a manual agentic loop, where your own code receives each `tool_use` block and calls the matching function. Put the approval check inline, immediately before invoking the wipe function.

If the console is already built on the SDK's tool runner (beta), which executes functions automatically, the gate depends on the language:

- **C#:** `runner.PushMessages(...)` does not stop the function. Gate inside `Run` and return a "user declined" result when the moderator refuses.
- **Go:** `AppendMessages` doesn't take over the loop, so gate inside the tool's handler.
- **Java:** `runner.setNextParams(...)` takes over from the loop and does stop the function.